What a company needs from a new AI law is the change relative to its existing practice, which may be small. Consumer protection, anti-discrimination and sectoral risk management are established principles, and some AI laws mostly reapply them to AI, while other laws impose duties that are genuinely new. On that reasoning, reg-gap-analysis, a skill in Anthropic's ai-governance-legal plugin in anthropics/claude-for-legal, instructs Claude: "Identify the delta from what you already do, not the full text of the law."